Hard preconditions in an agent should be limited, Anthropic advises, and any that are needed should move into the tools. If Y needs X's output, Y's tool checks for it and returns an instruction the model can act on. Anthropic's article "Building agents: When to fold subagents into your main agent loop" treats per-user permissions the same way: each tool checks what the calling user may see or do and returns a plain refusal the model can read. One loop can then serve users with different access, without a separate agent per permission level.